The long-running agent pattern on Claude Platform consists of the memory tool plus whatever other tools the job requires. Memory is declared like this, and the remaining tools are added alongside it in the same array:

```json
{
  "tools": [{ "type": "memory_20250818", "name": "memory" }]
}
```

The roles stay separate. Memory persists state across conversations, the other tools carry out the work, and their behavior is unchanged by the presence of memory.